`cost_type` names the cost component of a row in the response of `GET /v1/organizations/analytics/cost_report`, the legacy cost report open to Claude Enterprise organizations with a `read:analytics` API key. When the request includes `group_by[]=cost_type`, the value is `code_execution`, `tokens` or `web_search`. In any other request the field is null, and the row's `amount` is the combined total of the components.